Nadia runs a security research newsletter and built a drafting tool on Claude Platform. In one reply the writing seemed to change partway through, and she wanted her review screen to draw a line exactly where a different model took over. Her first attempt compared sentence style, which was guesswork.

The beta Messages API (`POST /v1/messages`) already records that line. A `fallback` content block (`BetaFallbackBlock`) sits in the response's `content` array at the point where one model's output gives way to the next model's output. It has three fields besides its type: `from` is the model that declined, `to` is the model that writes what follows, and `trigger` is the cause of the handover.

Nadia's screen now walks `content` in order and draws its divider wherever a block has `type: "fallback"`.